When a check for clock skew between a plant's systems finds an offset of zero, that zero is still written down as a result. It appears next to the declared time zone for each data source and the rules for where shifts and days begin and end. These three items make up the time configuration report, which the `onboarding` skill of the Claude for Manufacturing plugin produces during setup.